After a seasonal sale, an outdoor-gear shop wants its Slack support channel to drop the special directions that Claude followed during the campaign. The developer sends an update without the `instructions` field, yet the old text remains.

In the Claude Tag API (beta, Claude Enterprise organizations only), an omitted setting keeps its value. To make a channel or workspace inherit again, set the value to `null` explicitly. The Python SDK writes that as `None`:

```python
client = anthropic.Anthropic()

channel = client.beta.organization.claude_tag.slack_channels.update(
    "slch_011CZkZmRt4vNq8sHbYw2KdX",
    settings={"instructions": None},
)

print(channel.settings.instructions)
```

The first argument is the channel's `slch_` ID. The returned channel carries no instructions, and only the inherited ones apply from then on. By default, a channel inherits from its workspace and from the organization's Slack defaults.